# Troubleshooting: 403 when listing chats through the Compliance API

**Symptom.** An integration reads the Compliance API's Activity Feed without trouble using a Console Admin API key, but listing chats returns HTTP 403 with this body:

```json
{
  "error": {
    "type": "permission_error",
    "message": "Missing required scopes. Got: ['api:admin', 'read:compliance_activities'] Needed one of: ['read:compliance_user_data', 'read:org_audit']"
  }
}
```

**Cause.** The `Got` list shows the scopes on your key, and the `Needed one of` list shows what the endpoint accepts. Content and directory endpoints of the Compliance API require a scope that an Admin API key made in Claude Console cannot hold. Only a Compliance Access Key, created in claude.ai, can carry it.

**Fix.** Ask the primary owner or an organization owner to create a Compliance Access Key in claude.ai, with scopes matched to the endpoints you call:

- `read:compliance_user_data` for chats, files, projects, project attachments, sessions, users, and group members.
- `delete:compliance_user_data` in addition, if the integration performs deletes on content endpoints.
- `read:compliance_org_data` for organizations, roles, groups, and effective organization settings.

For the failing chat listing above, the first scope resolves the error.

**When the fix is unavailable.** A standalone Claude Console organization, one without a parent organization, has no way to create a Compliance Access Key. For such an organization the chat, file, and other content endpoints are not available, and making another Admin API key will produce the same 403.